**If nobody on my team runs the verifier, does Anthropic stop writing our Access Transparency log? Also, an auditor wants to spot-check it.**

The log doesn't depend on you. Anthropic maintains the transparency log (beta) for your organization whether anyone verifies it or not, and verification is optional. It is simply the way you check the log for yourself.

Your auditor can do a spot-check. Hand over a sample of events, and with an API key that has the Activity Feed scope they can follow the same verification steps you would. `axt-verify events FILE` handles events already in hand. Note that the log is provided for information and isn't designed or certified to satisfy any security, privacy, or regulatory requirement.